**Q: Our tool list comes out of a hash map, so two workers serialize `tools` in different orders. Should I file that as a preserved-thinking bug?**

No. When the Claude API receives a replayed `thinking` block, it runs a prefix check, which confirms that the conversation before the block is unchanged from what the block's `signature` recorded. For `tools`, that comparison treats the array as a set keyed by tool name. A request listing `search`, `lookup`, `notify` and another listing `notify`, `search`, `lookup` match, so earlier thinking blocks remain valid on both workers. The condition is that the tools themselves are the same in both requests: only position is ignored. Sorting the array for the sake of this check gains you nothing.